**What do I need to provide to get started with Claude Managed Agents?**

*New here and a bit lost. Anthropic hosts the thing, fine, but what exactly am I supposed to hand over?*

You supply two configurations. The first is the agent config, which says what the agent is: its tools, skills, model and system prompt. It is versioned, and you can reuse it. The second is the environment config, which defines the sandbox where the agent works, and it can be reused across different agents. With both in place you run the agent, and each run is called a session. Anthropic takes care of the agent loop and provisions a sandboxed container for every session, unless you choose a `self_hosted` environment, where tools execute on your own worker.